Reading every organization member from the Claude Admin API in Go takes three steps: create an auto-paging iterator, loop while it has more members, and check for an error once the loop ends. The Go SDK fetches additional pages during the loop. The last step uses `Err()`, the loop uses `Next()` with `Current()`, and the iterator comes from `client.Beta.Organization.Users.ListAutoPaging`.

```go
params := anthropic.BetaOrganizationUserListParams{Limit: anthropic.Int(10)}
users := client.Beta.Organization.Users.ListAutoPaging(ctx, params)
for users.Next() {
	user := users.Current() // ...
}
if err := users.Err(); err != nil { /* handle */ }
```